**How to prepare the database and server Secrets for self-hosted Claude Managed Agents on Kubernetes**

The self-hosted Claude Managed Agents server needs a PostgreSQL database and three Kubernetes Secrets before its Helm chart, `cma-server`, is installed.

Begin with a temporary file that holds a generated password, then edit it to replace `sk-ant-...` with your Claude API key:

```bash
cat > secrets.env <<EOF
PG_PASSWORD=$(openssl rand -hex 32)
UPSTREAM_KEY=sk-ant-...
EOF
chmod 600 secrets.env
```

Connect to the database server as an administrator, for example with `psql`, and put the value of `PG_PASSWORD` where `...` appears:

```sql
CREATE ROLE cma_server LOGIN PASSWORD '...';
GRANT cma_server TO CURRENT_USER;
CREATE DATABASE cma_server OWNER cma_server;
```

Now create the namespace with its pod security labels, followed by the Secrets:

```bash
source secrets.env
ENCRYPTION_KEY=$(openssl rand -base64 32)
kubectl create namespace cma-server
kubectl label namespace cma-server pod-security.kubernetes.io/enforce=restricted pod-security.kubernetes.io/enforce-version=latest
kubectl -n cma-server create secret generic cma-server-db --from-env-file=/dev/stdin <<EOF
PGPASSWORD=$PG_PASSWORD
EOF
kubectl -n cma-server create secret generic cma-server-keys --from-env-file=/dev/stdin <<EOF
CMA_SERVER__API_KEY=$(openssl rand -hex 32)
CMA_STORE__CREDENTIALS_ENCRYPTION_KEY=$ENCRYPTION_KEY
EOF
kubectl -n cma-server create secret generic cma-server-upstream --from-env-file=/dev/stdin <<EOF
ANTHROPIC_API_KEY=$UPSTREAM_KEY
EOF
```

The sandboxes' namespace, `cma`, gets the same two labels when you create it.

Two cleanup tasks remain. First, run `echo "$ENCRYPTION_KEY"` and save the output somewhere outside the cluster. The server encrypts its stored credentials with this key, and a database that you restore needs it. Second, delete `secrets.env`. The database password is not lost, since `cma-server-db` retains it.